**Q: I've been filtering Notion `select` columns with `equals`, so I figured `multi_select` takes `equals` too. Does it?**

It doesn't; `multi_select` uses `contains`. The Notion API reference in the notion-api skill of Anthropic's claude-tag-plugins repository gives `select` and `status` properties the conditions `equals`, `does_not_equal`, `is_empty` and `is_not_empty`. A second group, made up of `multi_select`, `people`, `relation`, `created_by` and `last_edited_by`, takes `contains`, `does_not_contain`, `is_empty` and `is_not_empty`.

Two property types have shorter lists. A `checkbox` property supports `equals` and `does_not_equal`, while a `files` property supports `is_empty` and `is_not_empty`.